If a customer asks what an item costs or whether it is available, the figure or status given must come from a tool result that appears in the conversation, and the same holds for product details and store terms. Adding to the cart is constrained too, because the write takes only IDs that came back from an order or catalog tool during the session. Both grounding rules belong to the shopping agent in Claude for commerce, the open-source commerce agent blueprint for Claude.